`test-util` is the Cargo feature of the Anthropic Rust SDK (the `anthropic` crate, public beta) meant for testing code that calls the Claude API. It enables three items: the `transport::mock` module, `Message::mock`, and `beta().webhooks().sign`. None of them is available under the default features, which are `rustls`, `log` and `managed-agents`.

```sh
cargo add anthropic --features test-util
```